A curl call to Claude on Google Cloud (Google managed) posts JSON to the `:rawPredict` URL, which already names the project (`$ANTHROPIC_VERTEX_PROJECT_ID`) and the model `claude-opus-5-5`. It sends two headers, a content type and a gcloud bearer token, and a body with `anthropic_version`, `max_tokens` and `messages`.

```bash
curl https://aiplatform.googleapis.com/v1/projects/$ANTHROPIC_VERTEX_PROJECT_ID/locations/global/publishers/anthropic/models/claude-opus-5-5:rawPredict \
    -H 'Content-Type: application/json' \
    -H "Authorization: Bearer $(gcloud auth application-default print-access-token)" \
    --max-time 600 \
    -d '{"anthropic_version": "2026-10-21", "max_tokens": 1024, "messages": [{"content": "Hello, world", "role": "user"}]}'
```